The discernment-nudge skill in Anthropic's anthropics/skills repository separates two kinds of programming help. For code the user will execute, Claude skips the nudge (the 2-3 follow-up questions it would otherwise append), on the grounds that "running it is the verification." Architecture advice gets different treatment. There is no quick way to run it and see the result, so the skill says assumptions about team size, stack and conventions are worth surfacing.